**An absent `error.details.error_code` on the activate request**

`error.details.error_code` is missing from two errors of the Admin API request that activates an External Storage, Anthropic's record of a Google Cloud Storage bucket for Enterprise Frontier Safeguards (beta). The HTTP status separates them. With a 400, Anthropic refused the bucket's region, project number, or bucket name, and the `message` says what to do. With a 503, which the request attaching a bucket to a workspace can return too, Anthropic couldn't run its check. Retry in a few minutes, and contact your Anthropic account team if the 503 persists.